Joseph Chanda publishes a plugin whose many skills each register hooks, some with long matchers. Before adding another batch, he asks whether Claude Code puts a cap on how much his skills can register.

It does, starting with version 2.1.304. The skills from one source can register at most 1,024 hooks and 16,384 matcher characters per session. A source here means a repo, the user's own folder, or a plugin, and the limit applies to all the skills of that source together. For Joseph, every skill in his plugin counts against the same 1,024 hooks and 16,384 matcher characters, so he needs to total them across the whole plugin, not skill by skill, and keep both numbers within the limits.